**I'm putting together test uploads for our file check pilot. Which member attachments should trigger a request to our server?**

File checks (beta, Claude Enterprise) cover two kinds of attachment on claude.ai, and that includes Claude Desktop and the mobile apps:

- Files attached in a chat, including a chat in the unified Claude experience, or in a project.
- Files attached from a connector that are stored as files, such as images.

Don't rely on a plain text or code file as a test case, because one that the app reads itself is an exception. The new version of projects isn't always checked either. More generally, an upload type that isn't listed as covered might not reach your AI security server.